A product manager has added an AI writing button to his company's app, and customers are ignoring it. The model is capable, but his users are busy people who won't spend time coaxing good text out of it. He wonders whether other companies hit the same wall.

Apollo did, according to Anthropic's customer story about the sales engagement platform. Its early experiments with other AI models fell short. Competing providers offered AI capabilities, but Tyler Phillips, Apollo's AI Product Lead, said that "the technology can be very powerful, but it's not very accessible." Apollo's users "don't want to spend all day thinking about outbound," meaning outreach to prospects, and for them the writing quality of those first implementations wasn't there. Apollo then ran a blind test of models and chose Claude 3.5 Haiku.